Which agent version was involved, and which scheduled slot was it, when a firing got rejected? Claude Managed Agents (beta) stores both answers on the deployment run, its per-attempt `drun_` record. Version 3 of an agent appears as `{"type": "agent", "id": "agent_01ghi789", "version": 3}` in `agent`. A cron slot appears as `{"type": "schedule", "scheduled_at": "2026-05-09T00:00:00Z"}` in `trigger_context`. The parent deployment is in `deployment_id`, and the record's timestamp is in `created_at`. A rejection caused by an archived environment is labeled `environment_archived_error` in `error.type`.